Rate limits on the Claude API are not one fixed number. They vary along two lines: the tier that applies to the caller and the model being called. A limit quoted for one tier or one Claude model cannot be assumed to hold for another. Anthropic publishes the current values at `https://platform.claude.com/docs/en/api/rate-limits.md`, which is the place to check a specific tier and model combination.